**I like to check what an integration exposes before I add it. Which tools come with the PGA – Play Golf app for Claude?**

The PGA – Play Golf app, which helps users find a golf coach, provides four tools:

- `book_golf_lesson`
- `get_golf_coach_availability`
- `search_golf_coaches`
- `search_golf_programs`

Going by the names, two of them are search tools, one for coaches and one for golf programs. A third retrieves a coach's availability, and the remaining one books a lesson. That set lines up with the uses given in the app's Claude marketplace listing, which are comparing coach offerings, viewing availability and booking a lesson that fits the user's schedule.